**Q: I copied my Dispatch data to the "Claude Dispatch" project, so my scheduled tasks will now run from there, right?**

No, copying doesn't make them run. What the project receives from Dispatch, the retired Claude Cowork beta feature, is a file describing your scheduled tasks: what each one does, when it runs, and which folders it uses. The file is purely a list and executes nothing. One-time tasks are left out of it altogether. Use it as a reference when rebuilding your schedule, and look at your current scheduled tasks first. Tasks that already moved to the cloud keep running, whereas those still on your computer stop when Dispatch turns off for your account.